`StorefrontBackend` and `MerchantBackend` are the two backends in the `anthropics/commerce-agents` packages. The shopping agent works over a `StorefrontBackend` and serves a customer. The merchant agent works over a `MerchantBackend` and serves an operator, and every write it makes is a staged change that the host then applies. A project that builds both roles gets two sibling modules, and each module has its own backend, config, skills directory, and sessions. One process may still mount both agents, which is what `examples/retail/api/main.py` does.